**Q: When is a new runtime check acceptable in anthropic-sdk-csharp?**

REVIEW.md in anthropics/anthropic-sdk-csharp reports as Important a new runtime check of an API response, including a model's tool input, or a new runtime type check of input the caller's types cover, where the code could go on without it. A clearer error for a value that would fail anyway doesn't justify one, and neither does idiom or robustness. Four cases are exempt:

- a null check on an optional value
- a value that decides a security or permission question
- a tool runner parsing a model's tool input into the tool's declared type
- reading into an error body that may not be an object, where that read would otherwise throw; the fields it reads still pass through as-is